**How can I tell whether Anthropic approved my connector for sign-up?** The row went back to **Test link only**, so I'm guessing the request was rejected or lost.

**Answer:** That label doesn't imply either outcome. In the Claude Console's **Sign-up with Claude** column, an approved connector keeps reading **Test link only** until Anthropic turns on the **Continue with Claude** dialog box for your listing. A connector that didn't pass reads **Not approved**.

Don't submit the connector a second time. To learn whether it was approved, ask [Anthropic support](https://support.claude.com/en/articles/9015913-how-to-get-support). Sign-up from your connector is part of signing in with Claude, which is in beta.